**Q: My instinct is to upload my project files to Claude first and sort out the details later. Is there anything I should do before that?**

Reverse the order. The Claude Academy course AI Fluency for Scientists (beta) advises two pieces of preparation before you give an AI your work: develop a plan for how you will collaborate with it, and decide what data you feel comfortable sharing with it.

The course's opening section, Lay the groundwork, is devoted to this. You finish it understanding different approaches to collaborating with AI and holding rules for what you want to share. Those rules are kept in a "sharing rules" file, which later exercises reuse, for example when Claude interviews you about your research.